**Tracing an unexpected value back to its level**

When a Slack channel shows behavior that nobody configured on the channel itself, look outward: first at its workspace, then at the organization's Slack defaults. Those defaults are edited by an organization owner in claude.ai, mostly on the Slack page, and not through the Claude Tag API (a beta for Claude Enterprise organizations). If the channel is a code channel or is shared across an Enterprise Grid, an additional level may be involved. Each of these levels is called a Claude Tag scope.